**`/v1/organizations/claude_code/managed_settings/configuration`**

The `configuration` path, in the Claude API's beta Organization endpoints, covers two organization-level items for Claude Code managed settings: the mode, and the order of the RBAC (role-based access control) Groups. `GET` retrieves both. `POST` changes the mode, the RBAC Group order, or the two together, in one atomic write.

```
GET  /v1/organizations/claude_code/managed_settings/configuration
POST /v1/organizations/claude_code/managed_settings/configuration
```